**Design note: two update tracks for our Claude client dependency**

*Context.* Our .NET backend talks to the Claude API through the Anthropic C# SDK, the `Anthropic` package. We need a rule for how new releases enter the codebase. A version number such as 13.0.0 has a major, a minor and a patch part, and for this package the first two mean different things to us.

*Track A: minor releases.* These arrive as routine pull requests and merge once the build and tests pass. We do not merge them unchecked. The package generally keeps to SemVer conventions, but it allows certain backward-incompatible changes in minor versions. One such category is a change that isn't expected to impact the vast majority of users in practice. Most teams would notice nothing, and we cannot know ahead of time whether our usage falls in the small affected group, so the tests decide.

*Track B: major releases.* These get an owner and a planned rollout. The reason is the API version, which every Claude API request uses. The C# SDK sends requests under the API version that was current when its major version was released, so the first number of the package version also determines the API version that our traffic runs on.

*Consequences.* While we stay on one major version, Track A updates leave our API version unchanged. When we want a new API version, the route is Track B: upgrade the package to a new major version. We schedule that work as an API change as well as a library change.